**Programmatic tool calling: string results and injection risk**

Programmatic tool calling delivers the output of user-defined tools to Claude's code as strings. On the Claude API, that code runs in a code execution container (`code_execution_20260120` or later). A string can carry anything, including code snippets or executable commands that the execution environment might process. Results should therefore be validated before use whenever a tool returns data from external sources or accepts user input. The danger is code injection, which arises if the output is interpreted or run as code.